Admin API support in Anthropic's Rust SDK comes from a Cargo feature, one of the optional switches on the `anthropic` crate. If you are writing a Rust tool that calls the Admin API through this beta SDK, the feature to request is named `admin`. Pass it to Cargo with the `--features` flag:

```bash
cargo add anthropic --features admin
```